**The `destination` field of Claude Code permission update entries**

`destination` is set on every permission update entry that a Claude Code `PermissionRequest` hook returns in `updatedPermissions`. It chooses whether Claude Code saves the change to a settings file, and which file that is. There are four values:

| `destination` | Writes to |
| :- | :- |
| `session` | no settings file |
| `localSettings` | `.claude/settings.local.json` |
| `projectSettings` | `.claude/settings.json` |
| `userSettings` | `~/.claude/settings.json` |